**Q: All our services send traces to one observability platform, and the Claude calls are a blank spot. Do I need to write my own instrumentation?**

Look at OpenTelemetry export first, which launched in beta on October 14, 2026. It lets you trace both Messages API requests and Claude Managed Agents sessions in the observability platform you use.

Spans can come from two places. On the client side, the Claude SDK emits them in seven languages: Python, TypeScript, C#, Go, Java, PHP, and Ruby. Spans from the API itself need a setup step, which is adding an OpenTelemetry destination in the Claude Console. If you want the API's spans as well as the ones your SDK produces, configure that destination.